`required` declares a field of a tool's input class in the Anthropic Ruby SDK, where that class inherits from `Anthropic::BaseModel`. It takes the field name as a symbol, then the type. A number can be typed as `Float`, and a field with a fixed list of values uses `Anthropic::InputSchema::EnumOf`.

```ruby
class CalculatorInput < Anthropic::BaseModel
  required :lhs, Float
  required :rhs, Float
  required :operator, Anthropic::InputSchema::EnumOf[:+, :-, :*, :/]
end
```

The tool's `call` method compares the enumerated value with symbols, writing `case expr.operator` followed by branches such as `when :+`.